Some Workspaces accept only `internal` storage because External Storage isn't available to them. External Storage is the Claude API's beta resource for a bucket registered from an organization's own cloud account, managed under `/v1/organizations/external_storage`. When a request runs into this restriction, the API answers with HTTP status 400 and explains why in the `message`. Code can recognize the case by the error code `external_storage_not_available`:

```
error_code: "external_storage_not_available"
```